Finding a particular video and keeping a collection of recordings in order are tasks that a Tella user can carry out from Claude. Searching videos is supported, and so is managing playlists, tags, chapters and thumbnails. Tella is a video recording and sharing tool, and the integration that gives Claude these organizing abilities over a Tella library is the Tella connector in the Claude marketplace.